The reg-gap-analysis skill, from the privacy-legal plugin in Anthropic's claude-for-legal repository, sets tags for citations that do not come from model knowledge. A citation retrieved by a tool keeps its source tag, which is `[Westlaw]`, `[issuing authority site]` or the name of the MCP tool. One found by web search remains `[web search — verify]`. One supplied by the user remains `[user provided]`.